**After migrating off `coordinator`, my agent began launching workflow runs I never enabled. Why?**

Defaults turned them on. When a Claude Managed Agents (beta) agent moves to `multiagent_20261001` and the update omits `workflows` or `subagents.inline_agents`, each omitted setting becomes enabled. The first lets the agent start workflow runs, programs that run many agents in the background. The second lets it define subagents itself. To keep either off during a migration, set it to `{"type": "disabled"}` in that same update. This block disables both:

```json
{
  "multiagent": {
    "type": "multiagent_20261001",
    "subagents": {
      "type": "enabled",
      "predefined_agents": [
        { "type": "agent", "id": "agent_01J8XkN5uT3vHpLqRfWdY2" }
      ],
      "inline_agents": { "type": "disabled" }
    },
    "workflows": { "type": "disabled" }
  }
}
```

Include `advisor` too when migrating an agent that has one.